Search volume, cost-per-click (CPC) ranges and budget guidance all arrive together with the keyword suggestions that one Claude marketplace plugin produces. For an emergency plumber based in Chicago, the request would be typed like this:

```
/keyword-research emergency plumbing business in Chicago
```

The plugin behind the `/keyword-research` command is Adspirer Ads Agent, which lists keyword research among the areas its tools cover.